# Four readings of Claude Platform data that stopped being safe

An integration can keep running while an assumption beneath it turns false. Four changes from December 2026 and January 2027 altered what familiar values mean.

**"Every usage row names a model."** On December 22, 2026, Claude Enterprise cost and usage reports became able to carry `null` in three fields: `model`, `product` and `context_window`. The change covered data from November 1, 2026 (UTC), in both the Usage and Cost Analytics API and the Claude Enterprise Analytics API. Integrations have to accept the null values.

**"A higher total means new charges."** The same Claude Enterprise reports began, on the same date, to show some costs while the month is in progress, where earlier those costs appeared after it closed. Nothing new was charged. Totals for November and December 2026 can nonetheless exceed those in reports saved earlier, so the remedy is to request both months again and overwrite the stored rows.

**"No instructions returned means none were saved."** The Compliance API's user preferences endpoint, which is in beta, started withholding some members' saved instructions on January 5, 2027. Those affected are some of the members who were part of a domain claim, or who started moving their personal account's data into an organization. They look as if they have no instructions, and saving new ones later doesn't change that.

**"The newest plugin version is the one being served."** As of January 7, 2027, a Git-synced update to a member-owned plugin could wait for its content scan while the member stayed on the version they had. Organizations receive this change gradually. Plugins API code needs an update if it equates newest with served, or if it searches the plugin's scan result for failed updates.